**Reporting content in Claude outputs and shared conversations**

Anthropic offers content controls to two groups of people. Site owners can control what appears in Claude outputs that use web search. Users and members of the public can report problematic content, either when another user has shared it publicly or when they receive it in a Claude output. This passage covers the second group.

A shared Claude conversation can be reported in two ways. The first is in-product: the shared content carries a "report" button. The second is Anthropic's standalone reporting form. Both routes apply to all content within a shared Claude conversation.

A reporting form also serves content in Claude outputs, along with shared Claude content. A person who believes that content violates Anthropic's usage policies or local laws, and that it should be removed or restricted, can report it through that form, which accepts all content types. Copyright and trademark disputes are the exception, since Anthropic has separate instructions for them.

Anthropic reserves two rights in connection with repeated misuse. It may suspend users who frequently provide manifestly illegal content. It may also suspend the processing of notices from users who frequently submit notices that are manifestly unfounded. The two measures differ in what they suspend: the first applies to the user, and the second applies to the handling of that user's notices. Anthropic provides a warning before suspension.